**One summary, thirty later turns: how many compaction charges?**

An application has Claude summarize a conversation once, then includes the summary at the start of the next thirty requests. It pays a compaction cost for one call, the one that wrote the summary, and that call also uses up rate limit just as an ordinary request does. The thirty requests that carry the summary incur no further compaction charge. These are the billing rules for on-demand compaction, the beta Claude API feature whose summary arrives as a `compaction` block.